**Public** links to Claude Code cloud and Remote Control sessions are offered on Max, Ultra, and Pro plans. If you share one and then move to the Free plan, the link stops opening for recipients. It isn't lost, though: upgrade at claude.ai/upgrade to a Max, Ultra, or Pro plan, and that same link opens again without any further step.